Handling e-signature templates from Claude is covered by six tools that carry the `template_` prefix. Five pair that prefix with a single verb: `template_create`, `template_update`, `template_get`, `template_list`, and `template_delete`. The sixth, `template_create_document`, mentions both a template and a document in its name. These tools come from SignWell, the Model Context Protocol (MCP) server listed in the Claude marketplace for SignWell's e-signature workflows.